**Q: How does Claude find out about file downloads when it's driving my browser? The file often finishes several actions after the click that began it.**

Your application reports them as events. The browser use tool (`browser_toolset_20260801`) takes download entries in `state_changes`, the side-effects list within the `browser_state` block on a tool result. You pick a `download_id` for each download, and reusing it links the events across results.

Since a download proceeds asynchronously and may outlast the call that triggered it, three types cover its life cycle: `download_started`, `download_completed` and `download_failed`. For example, a click on a CSV link returns `download_started` with `download_id` `"dl-1"`. If the file lands during a later `screenshot` call, that result reports `download_completed`, again with `"dl-1"`.